**Our company hasn't settled on a cloud yet. Which models let me build on Managed Agents async tools without being tied to one platform's list?**

Choose from the eleven models that support async tools in Claude Managed Agents on all three platforms, which are the Claude API, Claude Models on Google Cloud (Anthropic managed), and Claude Platform on AWS:

- Claude Fable 5.2, Claude Fable 5.1, Claude Fable 5
- Claude Opus 5.6, Claude Opus 5.5, Claude Opus 5, Claude Opus 4.8
- Claude Sonnet 5.6, Claude Sonnet 5.5, Claude Sonnet 5
- Claude Haiku 5.5

Async tools let the agent keep working and answer messages while tool calls run. They are in beta everywhere and need the beta header `managed-agents-2026-04-01`. Claude Mythos 5.2, Claude Mythos 5.1, and Claude Mythos 5 aren't in the shared set, because Claude Platform on AWS doesn't list them for the feature.